Context editing and compaction treat old content differently on the Claude API. Context editing works by rule: it clears old tool results or old thinking blocks and does not summarize them. Compaction, which is in beta, has Claude write a summary on the server that replaces the older turns. A developer who wants rule-based clearing of those two content types should use context editing.